A hobbyist has received a bracket design from a friend as a STEP file, but the software she uses for 3D printing needs STL or 3MF. She isn't sure whether an AI agent's add-on is meant for this kind of request.

The 3D CAD Converter plugin in the Claude marketplace includes a component, contenta-cad, whose description names that case. It is to be used when the user asks to convert STEP, IGES or BREP files to STL, OBJ, 3MF, glTF/GLB, FBX, PLY or other formats. STEP is among the three starting formats, and both STL and 3MF are among the named targets.

With the plugin added through "Add to Claude," she would ask for the STEP file to be converted to STL or 3MF. The plugin is for a Windows PC, and contenta-cad converts with the `cadconvert` command-line tool.